A CTO has approved running Claude Code on her company's own compute and now has to decide who looks after it. A single enthusiastic developer has volunteered to set it up on the side.

Anthropic advises planning for a team instead. For Claude Code self-hosted environments, a platform, developer experience or developer productivity team should own setup and ongoing operation. The work centers on runners, the long-lived processes that pick up sessions and start a Claude Code process for each. It includes building and maintaining the runner image and updating runners. If the company uses on-demand mode, the team also runs the orchestrator, the component that starts a runner as sessions arrive and stops runners when work finishes. The CTO should assign these continuing duties to one of those teams.